A mobile developer named Tomás likes to open his work early as a draft so that teammates can watch it take shape. After three days of commits, he notices that the list of people who still need to approve has never appeared on his pull request, and he starts messaging the team lead to ask whether something is broken.

Nothing needs repair. That list comes from Claude Approvals, the GitHub pull request check that reports who still has to approve, and a draft pull request is one of the causes of a missing **Claude Approvals** check. The fix is to mark the pull request ready for review.

If the check is still absent after that, Tomás can look at the other causes within his reach, starting with whether the policy file sits at `.claude/approvals.yml` in the repository's root on the default branch.